**Which Claude models did Rocket.new use for which jobs?**

Anthropic's case study on Rocket, the single-prompt website generator, described a hybrid setup that routed tasks across three models:

- Claude Opus 4.6 took on deep research and the strategic decisions about site architecture and user flows.
- Claude Sonnet 4.5 did the code generation, producing clean, production-ready HTML, CSS and JavaScript.
- Claude Haiku 4.5 was used for tasks optimized for speed and cost, where lighter processing was sufficient.

The case study says this division let Rocket optimize for quality and cost together. The assignments reflect Rocket's routing when the case study was written.